After building a deck or an interactive tool with Claude, you may want to return to it, make further edits, and share it with others. Outputs like these are called artifacts, and subscribers on a paid Claude plan have them saved for exactly that purpose. The place to find them again is the Artifacts tab.